# Exercise: fix the stale constants

A TypeScript service keeps its assumptions about Claude in one file. It sends Messages API requests to two routes: the first-party Claude API and Claude Models on Google Cloud (Anthropic managed). Read the file and find the problems before checking the answers.

```typescript
// after upgrading to TypeScript SDK 1.0.0
export const MAX_REQUEST_MB = 128;     // used for every route
export const FAST_MODE_ON_GCP = false; // Claude Opus 5.5
// upgrade note: only the API version changed
```

## Answers

**`MAX_REQUEST_MB`.** The figure is right for one route. On October 28, 2026, the maximum request size went from 32 MB to 128 MB for the Messages API and the Token Counting API on the first-party Claude API. That announcement named no other platform, so the constant should be split by route and the Google Cloud value checked separately.

**`FAST_MODE_ON_GCP`.** This is wrong. Fast mode was available for Claude Opus 5.5 on Claude Models on Google Cloud (Anthropic managed) from October 22, 2026, the day the offering launched. On that route Anthropic operates the Claude API, you reach it through your Google Cloud project, Google Cloud IAM controls access, and Google Cloud Marketplace handles billing.

**The upgrade note.** It tells half the story. TypeScript SDK 1.0.0, released October 21, 2026, did start sending API version `2026-10-21` by default. It also included breaking changes that do not depend on the API version. The same held for the other releases that day: Python 2.0.0, Go 2.0.0, Ruby 2.0.0, Java 3.0.0, PHP 1.0.0, C# 13.0.0 and `ant` CLI 2.0.0.